The FA follow-up prompt, where FA stands for formative assessment, is a question in the math reference of the `k12-lesson-differentiation` skill in anthropics/k12-teacher-skills. Claude is told to ask it after the tiered plan is delivered, not before. It reads:

> "Do you have any exit ticket results, diagnostic scores, or notes on where students got stuck — for example, whether they understood the concept but lost the procedure, or seemed confused about what the concept means?"